**Revoking a CA** (certificate authority) on a Claude Enterprise MCP tunnel makes requests fail immediately on any install that still uses that CA. The failures continue until one of two things happens: an Owner adds the CA again, or you replace it. This warning applies during the cleanup after a domain or ID correction, where a CA is revoked only on the wrong tunnel and is kept if one of that tunnel's installs still uses it.